# Four mistaken beliefs about redeploying a Claude Enterprise MCP tunnel

**"On Docker Compose, a proxy config edit needs only a proxy restart."** Restarting the proxy by itself can cut open calls. After editing `config/`, recreate the proxy (`mcp-proxy`) and the tunnel client (`tunnel-client`) together from the deployment directory:

```bash
docker compose stop tunnel-client &&
  docker compose up -d --force-recreate mcp-proxy tunnel-client &&
  sleep 5 && docker compose logs mcp-proxy
```

**"That command keeps the host available throughout."** It leaves a gap. New requests are not taken until two things have happened: the open calls have ended, and the new tunnel client has connected. Keeping a single host serving requires the dedicated no-gap procedure.

**"A stuck Kubernetes rollout can wait, because the old pods still work."** They work only until their next restart. When new pods don't reach Ready, meaning connected to Anthropic, find and correct whatever stalled the rollout immediately. The change is finished only when the old pods are all gone and each new pod is Ready.

**"Any tunnel listed in claude.ai can take a change without preparation."** A tunnel from the research preview comes with its own upgrade guidance, to be read before deploying a change. You can identify such a tunnel from its page in claude.ai: it displays a **Beta** badge or a **Beta token**, or it lacks a **Connect tokens** section.